Someone new to a legal team is asked to brief a manager on how a long-running vendor deal has evolved, and wants to know what shape the write-up will take. When no specific provision is named, the amendment-history skill in the commercial-legal plugin (from Anthropic's claude-for-legal repository) runs Mode 1, a summary of all changes. Its template opens with a header:

```markdown
# Amendment History: [Counterparty] — [Agreement type]

**Base agreement:** [date]
**Amendments:** [N] ([date of first] → [date of last])
**Last amended:** [date]
```

Three parts follow. "What changed — chronological" has one entry per amendment. "Net current state" is a table showing where each provision now stands. "Watch items" flags anything that looks inconsistent. The new team member gets the dates first, then the history, the present position and the open problems.